**`text_delta()` isn't giving me a plain string**

*Why can't I print `event.text_delta()` directly? Rust, Claude API SDK, streaming. I expected text from every event.*

The method returns an `Option`. A text delta is a stream event that carries a new piece of Claude's reply, and `event.text_delta()` holds that text when the event is one. Unwrap it with `if let`, which runs the body for text deltas and passes over events that have no text to give:

```rust
while let Some(event) = stream.try_next().await? {
    if let Some(text) = event.text_delta() {
        print!("{text}");
    }
}
```

In this snippet, `stream` comes from `client.messages().create_stream(params).accumulate().await?`. The variable `text` is bound only inside the `if let` block, which is where you print or forward it.